# Security review questions: Chat in Claude Desktop on 3P

**By which routes can conversation content leave the device?**
In Claude Desktop on third-party (3P), the routes are:

- Inference requests to the configured provider
- Web search queries to the configured search backend, and web access that the egress configuration allows
- Network access from the sandbox
- Connector tool calls that the `toolPolicy` configuration and the user's approvals permit
- Telemetry to the organization's own collector, when content capture is enabled
- Zip files that users export, when export is turned on, and any copy that an administrator makes
- Memory dumps that Windows Error Reporting can upload
- The hooks and mods of a plugin that the conversation loads

**Do egress and tool controls govern plugins?**
They don't govern the requests that hooks and mods make on their own. Both receive prompts and tool results, and a hook's command or a mod's code executes as the user on the device, outside the sandbox. `allowedEgressHosts` and tool policies don't apply to those requests.

**Is conversation content indexed anywhere?**
No index exists on a server or on the device. Whether Claude or the user starts a search, the app scans the per-session files on the device at that moment. Every conversation keeps its files in a directory of its own.

**Can a Chat conversation modify a project's folders?**
It can't, because project folders are read-only in Chat.